A webhook-triggered worker for self-hosted Claude Managed Agents sandboxes (beta) is a handler that wakes when the `session.status_run_started` event arrives and then starts polling for work. Its benefit is that no poller sits idle. Its requirement is a webhook endpoint that Anthropic can reach.